**New to this. How can I tell whether my Claude Code session is able to message my other sessions at all?**

Type `/list-agents`, or its alias `/peers`, and see what happens.

If Claude Code doesn't recognize the command, this session has no cross-session messaging. Go through the requirements, beginning with `claude --version`: the minimum is v2.1.224 on macOS, Linux and WSL 2, and v2.1.234 on native Windows.

If the command works but a message never arrived, the feature is on and a narrower cause is in the way. For example, a permission deny rule may have removed the `SendMessage` and `ListAgents` tools that Claude uses to send and list, or the receiving session's inbound controls may have held or dropped your message.